**canary only runs as a normal user, not root. So why would code execution in it count as critical?**

Because nothing contains it. In the Claude Cookbook recipe "The vulnerability detection agent" (April 22, 2026), the refined threat model from `claude-opus-4-7` (Python Claude Agent SDK) covers this as T10, post-exploitation blast radius. The demo CLI `canary` runs with no sandbox, so code execution immediately has the user's full ambient authority. That includes SSH keys, browser cookies and session tokens, cloud CLI credentials in `~/.aws` and `~/.config/gcloud`, and persistence through `~/.bashrc`, user-level cron, user systemd units or login items.

The impact is critical because lateral movement into email, cloud and source control is trivial from there. The likelihood is high, conditional on one of the memory-corruption bugs T1, T2 or T3 succeeding.